A supplier lookup returns a lead time, and Claude Opus 5.6 answers faster than the developer would like, without weighing the number. The fix can go in the system prompt:

```text
After each tool result, reflect on what it shows and plan your next step before you act.
```

A higher effort level is the alternative. Both options request more interleaved thinking, the name for reasoning that takes place after a tool returns and before the next call or answer. Claude Opus 5.6 often skips that reasoning when its next call is obvious.